**When Claude Desktop converts my PuTTY key for SSH on Windows, where does the converted key go, and is it encrypted?**

Claude Desktop 18.35363.0 or later stores the OpenSSH-format copy of a `.ppk` key in the `ssh\ppk-keys` folder of its application-data directory. The copy remains there for as long as a saved connection names the `.ppk` file. Access is limited to you, SYSTEM, and Administrators.

Encryption follows the original key. A key with a passphrase produces a copy encrypted with that same passphrase, and a key with no passphrase produces a copy that isn't encrypted. The copy exists because the OpenSSH client, `ssh`, can't read PuTTY's `.ppk` files when it connects an SSH remote session.